The IDE at a brewery-management software vendor underlines `UserListParams` in red, and the Java developer doesn't know which package to import. She is adding a monthly report of everyone in the company's Anthropic organization and has also stubbed a `while (hasMorePages)` loop.

The report calls the Admin API, which manages members, workspaces and keys on Claude Platform. In the Java SDK, its parameter builders live under `com.anthropic.models.beta.organization.*`, and `UserListParams.builder()` is the one for listing members. The hand-written page loop can go too, because `.autoPager()` on the list result fetches later pages and works in an ordinary enhanced for loop:

```java
var params = UserListParams.builder().limit(10).build();
for (var user : client.beta().organization().users().list(params).autoPager()) {
    // add the member to the report
}
```

That loop visits the members on every page. The default client reads an Admin API key (`sk-ant-admin...`) from `ANTHROPIC_API_KEY` automatically.